A developer reading through Anthropic's spreadsheet instructions for Claude wonders what software they rely on, and whether each job should begin by installing it.

Anthropic's xlsx skill (`skills/xlsx/SKILL.md` in the anthropics/skills repository) lists its dependencies. Three are pip packages: `openpyxl` for creating or editing with formulas and formatting, `pandas` for bulk data in or out, and `markitdown` for a quick look at a sheet. The skill describes all three as preinstalled. It tells Claude to write the script and import directly, and to `pip install` a package only if an import fails or the `markitdown` command is missing.

The fourth dependency is LibreOffice (`soffice`), which computes formulas when the skill's `scripts/recalc.py` runs. It is auto-configured for sandboxed environments via `scripts/office/soffice.py`. Both script paths are relative to the skill's directory.